**Q: I refreshed my MCP webhook subscription and the response says `deliveryStatus.active` is `false`. Do I need another call to switch it back on?**

No, the refresh you just made did that. In the MCP Events extension (SEP-3415, 2026-10-05), `active` in the optional `deliveryStatus` object of an `events/subscribe` refresh response says whether the server is currently delivering webhook events. A value of `false` means that the server had suspended retries after repeated failures, and that the refresh which returned this status has just reactivated the subscription. The server then resumes retrying pending events.

The cause of the failures may still be there, so read `lastError` in the same object, which gives a category such as `timeout` or `http_4xx`, and check your endpoint. Servers may omit `deliveryStatus` altogether.